A developer who has changed `scripts/build_wheel.py`, `scripts/update_cli_version.py`, `scripts/download_cli.py` or `scripts/_cli_version_validation.py` in Anthropic's Python Claude Agent SDK needs a way to exercise those build and release scripts from start to finish with no network access. The anthropics/claude-agent-sdk-python repository documents that procedure in a skill named `verify`, whose file path is `.claude/skills/verify/SKILL.md`.